**True or false: five claims about measured latency searches on the Claude API**

A measured latency search compares many speed changes on an eval. The baseline is the current setup, a configuration is one choice of model, effort and thinking, and a combination is a set of changes switched on together.

1. *The search always ends with two different configurations.* False. The fastest eligible configuration on the chosen wait is selected twice, first from those no costlier per task than the baseline and then from the whole eligible pool. When the cost limit does not exceed today's cost, a single configuration fills both places, and the report says so.

2. *Ties are broken by judgment at reporting time.* False. A decision rule recorded after the baseline run settles them. Each result still names the configurations tied with it, and where the user set a latency target, each result is marked as meeting or missing it.

3. *A change sized from logs needs no eval run.* False. Logs and single-request timings show seconds and say nothing about quality. The change meets the eval once, in a combination or when kept changes are removed one by one. Log-sized changes are not crossed into combinations.

4. *A change slightly under the quality bar may survive.* True. Quality within the noise of the bar is "can't tell", and the change stays in play if its point estimate is favorable. Missing the bar by more than the noise means "dropped".

5. *A tight budget trims configurations first.* False. Changes go first, sparing those with the biggest measured effects and any that moved the second wait (a wait tracked beside the chosen one). Configurations are trimmed afterward, and the best for each result stays.